Arjun, an engineering director at an edtech company, has decided to stop both Claude's automated pull request reviews and the check that tracks who must sign off. His instinct is to disable the reviews first, since they appear on the bill.

The two features are Code Review and Claude Approvals, and the order should be the reverse. When turning off both, turn off Approvals first, because an Approvals policy can start billed reviews where Code Review is off. A policy that names `claude/code_review` in an `if` condition or under `advisory` can be billed for a Code Review when a pull request opens and at each push.

Arjun therefore handles Approvals first: stale-approval dismissal on where GitHub requires approvals, the **Claude Approvals** check no longer required, Approvals off, Claude's approving reviews dismissed. Then he turns off Code Review.